Working in Python on a sheet-music arranging assistant, a developer wants to hand a running session one more score. Agents, environments and sessions were all made with `create`, so she types `client.beta.sessions.resources.` and searches her editor's suggestions for `create`. It is not there.

In Claude Managed Agents (beta) the operation is AddResource, and the SDK method is called `add`:

```
Python / TypeScript   client.beta.sessions.resources.add
Go                    client.Beta.Sessions.Resources.Add
REST                  POST /v1/sessions/{session_id}/resources
```

It attaches a `file` resource, such as her score, or a `github_repository` resource. It does not attach a `memory_store`, which is supplied only when the session is created, and self-hosted environments reject `file` and `github_repository` resources. The SDK sets the `anthropic-beta: managed-agents-2026-04-01` header on `client.beta.sessions.*` calls automatically.